Web fetch and web search are the lighter alternatives to browser use on Claude Platform. They cover reading pages that you can point Claude to and finding sources on the web. Both are server tools, which means the API runs them for you and there is no browser to operate. The browser use tool differs on exactly that point, since the developer's application has to run a browser and execute each call Claude makes.